**Using Claude Code with only a work account**

An organization can let its developers use Claude Code without giving them API keys, subscriptions, or claude.ai accounts. Each person signs in once in a browser with the corporate work account, from their own laptop. This works because requests to the model travel through a server the organization hosts, which applies the organization's own upstream credential, such as Amazon Bedrock credentials or an Anthropic API key. That server is Claude apps gateway, and it requires Claude Code v2.1.195 or later on the server and on developer machines.